A crossword-hint app has a deploy script that saves the workspace's new storage setting, sleeps for 30 seconds, lists the company's Amazon S3 bucket, and reports a failure because the bucket is empty.

The script is judging too early. With customer-owned storage, part of the Enterprise Frontier Safeguards (EFS) beta, a workspace's Sealed Safety Data is kept in a bucket in the customer's cloud account, but the change is not instant. For a workspace that had no bucket, it usually takes effect within 10 minutes and can take longer. During that wait, new objects might not show up under `slab/` or `safeguards-data/slab/`, and the workspace's Sealed Safety Data might go to Anthropic-managed storage. Both are expected after a successful setup. On Claude Platform, an existing Legacy Zero Data Retention workspace getting its first bucket is the exception: until the change takes effect, Anthropic retains no more than under that arrangement.